**A home-made traffic interceptor**

Dana, a backend developer, routes her laptop's traffic through a debugging proxy that she runs herself, and she has added her own certificate authority so it can inspect encrypted requests. Her administrator hears about it and asks whether this could affect the company's rules for the coding assistant.

It can. When a developer sends Claude Code's traffic through their own proxy and certificate authority, the proxy is able to answer in place of Anthropic. Claude Code in the terminal can then accept settings that Anthropic didn't send, in place of the ones that the organization set in the Enterprise Admin Console.

No console field and no key in the computer's managed settings limits this bypass. Only controls outside Claude Code do, so the administrator has to handle a developer-run proxy and certificate authority with something other than Claude Code's configuration.